**Q: I maintain a library that leaves authentication to whoever embeds it. I'm guessing Claude Security's early reachability audit won't call all my code accidentally exposed just for that?**

Your guess is right. For a library or framework, the early reachability audit (stage 2 of the attack-surface-analysis skill in the Claude Security plugin for Claude Code) treats the documented default posture as developer intent. Code that is early because the embedding application configures no boundary is classified intended-early, the label for deliberate early reachability, and it is noted as such. Here "early" means reachable before authentication, without victim interaction, or before a required protocol state transition. Intended-early items are not findings, but they do head the audit-attention list and earn scrutiny in proportion to their exposure.